Lena, a brand manager, wants Claude Code to follow her company's visual identity. A developer has set up empty skill folders for her, and she wonders what to fill in first and whether she has a part to play.

According to the skill-development skill in the plugin-dev plugin, implementation begins with the reusable resources: the `scripts/`, `references/` and `assets/` files identified during planning. This step may require user input. For a `brand-guidelines` skill, the user may need to supply brand assets or templates for `assets/`, or documentation for `references/`. Lena is the one who holds those files.

Cleanup belongs to the same step. Example files and directories the skill doesn't need should be deleted, and of references/, examples/ and scripts/, only those actually needed should be created.